Saved presets in a desktop journaling app still carry labels from earlier years: "Sonnet 3.5", "Sonnet 3.7" and "Sonnet 4.0". The developer is writing an upgrade step that rewrites stale presets when the app launches.

All three Claude models are retired, and Claude Sonnet 5.6 (`claude-sonnet-5-6`) is the suggested replacement for each. A Python rewrite table can cover every old ID, including both Sonnet 3.5 snapshots:

```python
REPLACE = {
    "claude-3-5-sonnet-20240620": "claude-sonnet-5-6",  # retired Oct 28, 2025
    "claude-3-5-sonnet-20241022": "claude-sonnet-5-6",  # retired Oct 28, 2025
    "claude-3-7-sonnet-20250219": "claude-sonnet-5-6",  # retired Feb 19, 2026
    "claude-sonnet-4-20250514": "claude-sonnet-5-6",    # retired Jun 15, 2026
}
```

"Sonnet 4" and "Sonnet 4.0" name the same model. The dates apply to the Claude API, Claude Platform on AWS, Claude Models on Google Cloud (Anthropic managed) and Microsoft Foundry, while Amazon Bedrock and Claude Models on Google Cloud (Google managed) set their own schedules.